**Telling a fork from a resume in a SessionStart hook**

*My SessionStart hook in Claude Code branches on the source value, and I handle forked sessions under `"resume"` because that's what they report. That's still right, isn't it?*

Not since Claude Code 2.1.214, released July 18, 2026. That version changed SessionStart hooks to report the source `"fork"` when a session begins as a fork. Before the change, such a session was reported as `"resume"`, which is where your assumption comes from. On 2.1.214 or later, a hook that checks only for `"resume"` won't match forked sessions. Add a case for `"fork"` if the logic should also run for forks, or use the separate value to treat the two kinds of start differently.